**Diagnosing a tag that can't be set**

When code can't add values to a project tag key's list or give projects a new value for that key, yet can still strip the key's value from a project, the behavior matches an archived tag key. When one particular value can't be put on projects that lack it, the behavior matches an archived value. Both cases come from the archiving rules of project tags, a beta feature of the Claude Admin API.